**I'm translating Claude error handlers from TypeScript to C# with find-and-replace: add `Anthropic`, swap `Error` for `Exception`. Safe?**

Not entirely. Check these three statuses by hand:

| Status | Python and TypeScript | C# |
| --- | --- | --- |
| 401 | `AuthenticationError` | `AnthropicUnauthorizedException` |
| 403 | `PermissionDeniedError` | `AnthropicForbiddenException` |
| 422 | `UnprocessableEntityError` | `AnthropicUnprocessableEntityException` |

Your rename breaks on 401 and 403. For a credential problem the C# SDK says "Unauthorized" where the other two SDKs say "Authentication", and for a key that lacks permission it says "Forbidden" where they say "PermissionDenied". The 422 class gains the `Anthropic` prefix and the `Exception` suffix. The C# classes are in the `Anthropic.Exceptions` namespace, whereas TypeScript exposes its classes as properties of `Anthropic`.